# Platform comparison: the Claude Code inbox socket

Claude Code sessions with cross-session messaging enabled, other than bare-mode sessions, receive local messages on an inbox socket. Scripts can post to their own session's socket, and the rules vary by platform.

| | Linux, including WSL 2 | macOS | Native Windows |
| :- | :- | :- | :- |
| Endpoint | Unix domain socket | Unix domain socket | Named pipe |
| Protection from other users | Restricted to your OS user | Restricted to your OS user | Each connection authenticates with a key only your OS user can read |
| Auth line | Optional | Optional | Required |
| Process evidence for a child | Works after the child exits | Only while the poster runs | None |

**Protection.** Whichever mechanism applies, sessions belonging to another user of a shared machine can't deliver to yours.

**Auth line.** This is the first line a script sends, with `<token>` replaced by the value of the exported `CLAUDE_CODE_MESSAGING_TOKEN` variable:

```json
{"type":"auth","token":"<token>"}
```

On native Windows, a connection that starts with anything other than a valid auth line is closed, and nothing from it is delivered.

**Process evidence.** Claude Code uses it to verify that a message came from the session's own child process, such as a hook. A container where Claude Code runs as process ID 1 has no such evidence. There, and on macOS after the posting process has exited, Claude Code instead verifies a child that sent the token in its opening auth line. Native Windows verifies own-child messages by token alone.